# Decision guide: does this contract issue go up, and to whom?

The escalation-flagger skill in the commercial-legal plugin (repository anthropics/claude-for-legal) has Claude classify a contract issue and then test it against the team's escalation matrix, the table of approval authority kept in the practice profile.

**Start by identifying the kind of issue.** The skill recognizes four:

- *Dollar threshold:* the contract's value exceeds someone's approval authority.
- *Term deviation:* a term lies outside the playbook fallbacks, the positions the team has documented as acceptable, so someone more senior must decide whether to accept it.
- *Automatic trigger:* an always-escalate item is present.
- *Business decision:* the question is not a legal call, and it belongs with the business owner rather than legal leadership.

**Then ask three questions in this order, stopping at the first yes.**

1. Is the issue an automatic trigger? Send it to the person named for that trigger. Triggers escalate whatever the contract's dollar value. The skill lists unlimited liability, IP assignment and anything on the "never accept" lists as typical ones.
2. Is the contract value above the reviewer's threshold? Send it to whoever has authority at that dollar level.
3. Is the term deviation outside all documented fallbacks? Send it to whoever can approve non-standard terms.

**Three answers of no mean there is nothing to escalate.** The reviewer can approve the issue. The skill tells Claude directly not to escalate terms that are actually fine: a term within the fallbacks recorded in `~/.claude/plugins/config/claude-for-legal/commercial-legal/CLAUDE.md` doesn't need to go up.